A solo founder has a coding agent building a gym-booking web app over many separate sittings. The agent jots notes whenever something seems worth saving, and the result is a pile of fragments that gives the next sitting no clear place to begin.

The notes live in the memory tool on Claude Platform, which keeps files under `/memories` between sessions in storage the founder's application controls. For software projects that span multiple agent sessions, the advice is to set up these files deliberately instead of letting them accumulate ad hoc during the work. The multisession software development pattern does so: a first session creates a progress log, a feature checklist and a reference to any startup script, and later sessions read the files and update the log. Arranged this way, memory becomes a recovery mechanism, with each new session resuming from the state its predecessor recorded.